**Why does my agent keep hitting a database that's down?**

*I'm running `claude-opus-5-6` through the Claude API with a hand-written tool loop. The lookup fails, I flag the failure, another call for the same tool comes back, and round it goes.*

Flagging the failure is correct. Whenever a client tool (one your code runs) fails, or Claude's call to it is invalid, you answer with a `tool_result` block whose `is_error` field is `true`. Claude might respond to that by issuing a new `tool_use` block for the same tool, which is the repetition you see.

The missing piece is a cap. Count the retries in your loop and limit how many it allows, so that a tool that keeps failing isn't run indefinitely.